Version upgrades at a car-sharing cooperative always involve a pair of GitHub projects, the member website and the API behind it. The lead developer wants one Java snippet that describes both for a single agent run.

Claude Managed Agents lets multiple repositories share a session. With the Anthropic Java SDK's beta classes, she builds a `List` of session resources, creating each element with `SessionCreateParams.Resource.ofGitHubRepository(...)`:

```java
import com.anthropic.models.beta.sessions.BetaManagedAgentsGitHubRepositoryResourceParams;
import java.util.List;

var resources = List.of(
    SessionCreateParams.Resource.ofGitHubRepository(BetaManagedAgentsGitHubRepositoryResourceParams.builder()
        .url("https://github.com/org/frontend")
        .mountPath("/workspace/frontend")
        .authorizationToken("ghp_your_github_token")
        .build()),
    SessionCreateParams.Resource.ofGitHubRepository(BetaManagedAgentsGitHubRepositoryResourceParams.builder()
        .url("https://github.com/org/backend")
        .mountPath("/workspace/backend")
        .authorizationToken("ghp_your_github_token")
        .build()));
```

Every entry states its own `url`, `mountPath` and `authorizationToken`. The website ends up under `/workspace/frontend` and the API under `/workspace/backend`, once she replaces the sample URLs and tokens with the cooperative's own.